A `risk_detection.serve` value of `false` keeps risk detection out of the console of a self-hosted Claude Managed Agents server. Remove the setting from the settings file and apply the change. Docker Compose has a second place to check: if `.env` sets `CMA_RISK_DETECTION__SERVE`, delete that line and follow the Docker Compose restart step.